**Q: `--drill` vs. `--review` vs. `--stats` in `/law-student:flashcards`: what's the difference?**

They are three modes of the flashcards skill in the law-student plugin of anthropics/claude-for-legal.

`--drill` is the quiz. It prioritizes cards that are due along with new cards. For each one it shows the question, waits for your answer, shows the card's answer, takes your self-assessment, and then updates the card's bucket and next review date. A bucket is the Leitner-style group that records how well you have been recalling a card.

`--review` lets you browse the deck by bucket.

`--stats` gives a progress snapshot and flags stuck cards for verbal drill.